**`usage.list_cost` and its sibling fields**

`list_cost`, inside the `usage` object of a Claude Managed Agents session, prices the session's consumption at public list rates. Its shape is `{amount, currency}`, and `amount` is an integer string in minor units (cents), so "500" in cents means $5. The same object carries token counts, `server_tool_use` with request counts for web search and web fetch, and `active_seconds`. Everything in `usage` is cumulative for the session.